"Restrict verified-domain connectors to your enterprise" is a setting on the Domains page of the parent organization console at admin.claude.com, part of Claude centralized management (in beta on Enterprise plans). When it is on, Claude accounts outside the enterprise can't connect supported connectors using an email address on the company's domains. Supported connectors include Google Drive, Gmail, Microsoft 365, and Slack. Parent organization owners and admins manage it once for every organization under the parent.